**Port 8080 in two files, and the setting that links them**

The number 8080 appears on both sides of an MCP tunnel's Docker Compose stack on Claude Platform (research preview). `config/mcp-proxy.yaml` has the proxy listen there:

```yaml
listen_addr: ":8080"
```

In `docker-compose.yaml`, cloudflared sends traffic to it by running `tunnel --no-autoupdate run --url http://localhost:8080`. The two programs live in different containers, yet `localhost` inside the cloudflared container still arrives at the proxy. The reason is a shared network namespace, which cloudflared joins through `network_mode: "service:mcp-proxy"`.